After switching computers, grant writer Priya folded her old "Spring appeal" project into a broader "Fundraising" project. Later she noticed that some of the spring files had never arrived, and she planned to redo the move.

That plan won't work here. In Claude Desktop on third-party (3P), an export from a version before 6.28899.2 can leave out project files, and once the project has been merged into another project, a later import doesn't bring them. Priya moves the files by hand instead. She finds the project's folder on the old device, by default inside **Projects** at the path shown under **Storage folder** in **Settings > Desktop app** (before 19.9903.0, under **Cowork files** in **Settings > Cowork**). She copies it to the new device without letting it replace a folder of the same name there, then adds the copied folder to "Fundraising".